**Getting a 403 with `spend_limits_admin_api_writes_not_enabled` on the Claude API. The name says writes, so reads should be fine?**

Not entirely, despite the name. In the Claude API's beta Spend Limits API, the error code `spend_limits_admin_api_writes_not_enabled` comes with HTTP status 403 and means that the organization cannot retrieve, set or delete spend limits with an Admin API credential. Retrieval is on that list alongside setting and deleting.

The error's `details` value is a `BetaSpendLimitsAdminAPIWritesNotEnabledErrorDetails` object, which repeats the code in its own field:

```
error_code: "spend_limits_admin_api_writes_not_enabled"
```